**Restoring an MCP tunnel install that missed the switch to a new CA**

Two fixes exist when an install of a Claude Enterprise MCP tunnel was left on a certificate authority (CA) that has just been withdrawn, for example an added Docker Compose host that never received the new certificate. You can ask an Owner to add that CA again, or you can replace it. Until then, requests on that install keep failing, and they began failing the moment the change was made. The cause is CA revocation, which an Owner performs under **Certificates**.